The "Past month" dropdown at the top of Claude's monthly recap sets the period that the recap covers. The recap loads for the past month by default, and the dropdown's other options are the past 3 months, the past 6 months, and the past year. Each range ends with the last full month. One exception applies: if the user had no activity last month, "Past month" shows the current month so far. The recap needs memory on and is offered on Free, Pro, Max, and Ultra plans, not Team or Enterprise.